The Airtable connector for Claude provides 12 tools, which its Claude marketplace listing names in alphabetical order: `create_field`, `create_records_for_table`, `create_table`, `get_table_schema`, `list_bases`, `list_records_for_table`, `list_tables_for_base`, `ping`, `search_bases`, `update_field`, `update_records_for_table` and `update_table`. The listing presents the connector as a way to ask questions about Airtable data, create and update records, and analyze that data through conversation with Claude.